`get_document_content` is the read tool in mcp-server-fhir (anthropics/healthcare) that fetches a document's text. It follows `attachment.url` to `Binary/{id}`, same-origin only, and decodes text-family types in-process: plain text, markdown, HTML/XHTML, RTF/richtext and the narrative sections of XML/C-CDA. Text comes back in one shape and binary types such as PDF, DOCX and images in another:

```
{id, content_type, text, untrusted: true}
{text: null, reason: "binary_not_extracted"}
```

A CDA document that wraps a base64 body is treated as binary.